**Claude Opus 5.6 with compaction: is Amazon Bedrock covered?**

*I saw example code pairing `claude-opus-5-6` with compaction and expected it to carry over to Amazon Bedrock. Will it?*

Not on that platform: Claude Opus 5.6 is absent from the Amazon Bedrock list. Threshold compaction, which summarizes older context automatically at a token trigger, is in beta on Amazon Bedrock through the Messages API only. The supported models there are Claude Fable 5.1 and 5, Claude Mythos 5.1 and 5, Claude Opus 5.5, 5, 4.8 and 4.7, Claude Sonnet 5.5 and 5, and Claude Haiku 5.5.

Check which product you are calling, since Amazon Bedrock (bedrock-runtime) is listed separately, and its compaction list does include Claude Opus 5.6.